Automating inline key updates for SPIRE workloads on the Claude API, with no public discovery endpoint, takes two stages. First, SPIRE Server writes its JWT signing keys to external storage each time it rotates them. Second, the Anthropic federation issuer's inline keys are updated through the Admin API, a step that the first stage does not perform. The first stage is handled by a BundlePublisher plugin set to `format = "jwks"`, chosen from `k8s_configmap`, `gcp_cloudstorage` or `aws_s3`.